**Installed `anthropic[vertex]`, now what module do I import from?**

*I ran the install and went looking for a new Vertex-named module, but I can't find one. Did the extra fail?*

Nothing failed. In the Anthropic Python SDK the client classes already live in the base `anthropic` package, and the bracketed extra only adds the dependencies that a given client needs. Import from the top level:

```bash
pip install "anthropic[vertex]"
```

```python
from anthropic import AnthropicVertex
```

`AnthropicVertex` is the client for Claude Models on Google Cloud (Google managed). The pattern is identical for the other five platform classes: `AnthropicBedrockMantle`, `AnthropicBedrock`, `AnthropicAWS` (beta), `AnthropicGoogleCloud` (beta) and `AnthropicFoundry`. For Microsoft Foundry you write `from anthropic import AnthropicFoundry` and skip the extra, because that client has no additional dependencies.